**Q: Our AWS credentials live in custom-named env vars. What does the Claude Code setting to link them look like, and what do the variables need?**

Add an object to `sandbox.credentials.awsPairs` in user or managed settings. It takes `accessKeyIdVar`, `secretAccessKeyVar`, and an optional `sessionTokenVar`:

```json
{
  "sandbox": {
    "credentials": {
      "awsPairs": [
        {
          "accessKeyIdVar": "MY_KEY_ID",
          "secretAccessKeyVar": "MY_SECRET_KEY",
          "sessionTokenVar": "MY_SESSION_TOKEN"
        }
      ]
    }
  }
}
```

This groups the three variables into one credential so the sandbox proxy can re-sign SigV4 requests. Each variable you name must also exist in `sandbox.credentials.envVars` as a `mask` entry covering the whole value, which rules out `extract` and `decode` on those entries. A variable can fill just one slot across all your pairs, so it can't be reused in a second pair.